The Hard rule is a paragraph that Anthropic's Haiku coding block and Opus checkpoint block have in common. Both are executor system prompts for the Claude API's beta advisor tool, through which the executor model consults a stronger advisor model. The shared wording is:

```text
Hard rule: your first write_file, edit_file, or state-changing bash call on a task must be preceded by an advisor call in the same or an earlier turn. Read-only orientation commands (ls, cat, grep, find) are not state-changing. This is a checkpoint, not a difficulty judgment. It applies to one-line edits too.
```